A newsroom's fact-checking tool closes its live view whenever the agent's turn ends. An editor halts the agent mid-check and types a different claim to verify, and the view shuts before the new work shows up.

The order of events in Claude Managed Agents (beta) explains it. Once the agent applies a `user.interrupt`, that event appears on the stream and the interrupted turn ends with a `session.status_idle` event. The agent then starts its next turn with the `user.message` sent after the interrupt. The idle event's `stop_reason.type` is `end_turn`, the same value that a turn gets when it completes on its own.

The stop reason alone therefore can't tell the two cases apart. Note when a `user.interrupt` event passes on the stream, and if a message followed it, keep reading past that idle event. With workflow runs open, the idle event might not arrive, because a running one can keep the session `running`.